**Q: Rocket Money already had an app with millions of users. Why bother building an agent like Rowan on top of that?**

The app's value depended on people doing the work themselves. Many people who want to manage their money well don't have the time, aptitude, or interest to sit in an app, and Rocket Money wanted to reach them without asking for their attention. Aaron Dignan, Rocket Money's VP of Product & AI, observed that the most successful people have a financial expert looking after their accounts, and he asked, "What would it mean to put that in everyone's pocket?" Chase Adams, VP of AI Engineering, stated the goal more bluntly: "I don't want to make anyone open a dashboard or read a graph." Rowan, the company's text-message agent built on Claude, came out of that aim.